The `null` row in a usage report grouped by `user_profile_id` collects usage that named no user profile. Alongside it, the report from the beta Usage and Cost Analytics API has one row for each user profile (end-customer record) with usage. On the Claude API or Claude Models on Google Cloud (Anthropic managed), page through the complete report first, and then compare the `null` row's `requests` with the total over all rows.